**A colleague told me the preferred way to clear a CORS error on our Zoom Video SDK signature backend is to proxy it rather than change the backend's CORS settings. Is that right?**

Yes, your colleague matches the Video SDK web reference in the Zoom plugin for Claude (anthropics/knowledge-work-plugins). For a CORS (cross-origin) error on the signature endpoint, the option it marks as recommended is using an nginx proxy to serve the endpoint from the same origin as the frontend. It lists two other solutions as well: configure CORS on the backend with explicit origins, and ensure that both the frontend and the backend use HTTPS. These address the cause it gives for the error, which is an HTTPS frontend calling an HTTP backend, or a backend on a different origin.